A tutoring chatbot gets a fresh IAM role on Claude Platform on AWS. The developer attaches a single policy, one that denies `aws-external-anthropic:CreateBatchInference` and `aws-external-anthropic:CreateFile` on the workspace, and expects ordinary chat calls to work. The role cannot call the model at all.

The cause is that a Deny-only policy grants no permissions. That policy is the feature lockdown meant for workspaces with Zero Data Retention (ZDR) data; it removes batch creation and file upload but allows nothing, including `POST /v1/messages`.

An Allow policy must be attached alongside it. One option is `AnthropicInferenceAccess`, the narrowest AWS managed policy sufficient to run inference. The other is a custom single-workspace policy that allows `CreateInference`, `CountTokens`, `GetModel`, `ListModels` and `GetWorkspace`, each prefixed with `aws-external-anthropic:`, on the workspace ARN. If the chatbot authenticates with an API key, the custom policy also needs `aws-external-anthropic:CallWithBearerToken` allowed on `Resource: "*"`.